`new_otlp_content_capture` and `previous_otlp_content_capture` are optional fields of the Claude Compliance API activity `org_cowork_otlp_settings_updated`, which logs updates to Cowork OpenTelemetry export settings. They give the organization's content-capture settings after and before the change, each as a sorted list of category names. An empty list means content capture is explicitly turned off. Null means something different: the settings are not set, or the update did not modify them.